`reason_code` is a value in a Claude Managed Agents `auto` evaluation, nested in `evaluation.evaluated_permission` on tool-use events where the server's determination is `ask` or `deny`. Examples are `high_risk` and `indeterminate`. The field is intended for client code to branch on and to keep in audit records. It is not text to show end users, so keep the raw code out of user-facing messages.